**Lab exercise: two Claude Tag reads with the Python SDK**

*Prerequisites:* a Claude Enterprise organization, since the Claude Tag API is a beta (header `experimental-claude-tag-2026-10-21`) offered only to those, and an Enterprise Admin API key in `ANTHROPIC_API_KEY`.

**Part 1: find the IDs.** The read requests take Claude Tag's own IDs, `slch_` for a channel and `slws_` for a workspace, so start from Slack's IDs and filter a list. Send `slack_workspace_id` to List Slack Workspaces. Send `slack_workspace_id` (required) together with `slack_channel_id` to List Slack Channels. One item in the result means that the workspace or channel is set up, so Claude Tag has a settings record for it.

If the list is empty, nothing is set up under the IDs you sent. Before choosing another channel, ask whether this one is shared with a whole Slack Enterprise Grid, because it might be stored under the Grid's ID.

**Part 2: read both objects.** Replace the sample IDs with yours.

```python
import anthropic

client = anthropic.Anthropic()

workspace = client.beta.organization.claude_tag.slack_workspaces.retrieve(
    "slws_011CZkZnWa7xPc3uJfZe5LgT"
)
channel = client.beta.organization.claude_tag.slack_channels.retrieve(
    "slch_011CZkZmRt4vNq8sHbYw2KdX"
)

print(workspace.settings.instructions)
print(channel.settings.enabled)
```

**Part 3: interpret the channel output.** The channel read uses Get Slack Channel without `include_inherited`, so the response contains stored values only. Any setting that the channel inherits appears as `null` in the JSON.

*Question:* The JSON shows `enabled` as `null`. Is Claude off in the channel?

*Answer:* The read doesn't say. The setting is inherited, so the stored value is missing. Finding out whether Claude is on requires reading what applies in the channel.